Tomasz is tidying the HTTP client that his insurance company's deployment pipeline uses to upload skill bundles for staff. He finds a header with a date in its value, wonders whether it is still needed, and is about to strip it out along with other clutter.

The header is `anthropic-beta: ce-plugins-2026-09-01`, which belongs to the Claude Plugins API. The API accepts it but does not require it, so Tomasz may keep it or remove it. Removing it carries one condition: a request without this header must send the `anthropic-version` header. His call to Create Plugin (`POST /v1/organizations/plugins`) should therefore never go out with both headers missing. If he keeps the beta header, it looks like this:

```
anthropic-beta: ce-plugins-2026-09-01
```

The Plugins API works for Claude Enterprise organizations only, not for Claude Platform (Claude Console) organizations or organizations with HIPAA readiness enabled.